**Request content is the unit that gets cached**

Request content, meaning what the application sends, is what a Claude API call with prompt caching stores. The response generated by that call is not part of the entry. In this tool-use step with thinking, the breakpoint sits on the tool result:

```text
User: ["What's the weather in Paris?"],
Assistant: [thinking_block_1] + [tool_use block 1],
User: [tool_result_1, cache=True]
Response: [thinking_block_2] + [text block 2]
```

The cache holds the user message, `thinking_block_1`, `tool_use` block 1 and `tool_result_1`. It leaves out `thinking_block_2` and text block 2.